Cost can keep climbing in a Claude Managed Agents session after its session budget cap has been reached, beyond the usual overshoot of one model request per running thread. The cause is scripts and calls that were still open when the cap was hit, since these are able to carry on. This extra overrun applies to sessions that use async tools.